`file_id` is the reference to a file uploaded with the Files API, and it is the source kind to choose when a PDF for Claude is large or will be used repeatedly. The upload happens once, and later Messages API requests name the file in a `document` block. This works only on platforms that support `file_id` sources. With the Anthropic Python SDK, the upload looks like this:

```python
client = anthropic.Anthropic()

with open("/path/to/document.pdf", "rb") as f:
    file_upload = client.files.upload(file=("document.pdf", f, "application/pdf"))
```